Credential masking in Anthropic Sandbox Runtime (srt), selected with `mode: "mask"`, replaces a credential with a sentinel inside the sandbox and has the proxy restore the real value on egress. It requires `network.tlsTerminate`, so that the real value only leaves over a verified TLS connection, unless `credentials.allowPlaintextInject` opts out of that requirement. Platform support differs for files: they are masked on Linux only, and macOS denies a masked file instead.